A machine learning researcher starts long evaluation jobs and switches to reading papers. Messages printed inside Claude Code go unseen, so he wants his mod to alert him outside it when a job ends.

`$.ui.notify(text)` in the Claude Code mods API sends a notification from the user's terminal, outside Claude Code. It goes out the way the user's `preferredNotifChannel` setting says. The title is the mod's name unless the mod passes a non-empty `{ title }`, which is shown as given.

```javascript
$.ui.notify('Evaluation finished')
```

The mod can't choose the channel, and Claude Code doesn't limit how often a mod notifies. The user's setting is the only switch, so a mod that calls `$.ui.notify` from a frequent timer gets no throttling from Claude Code. A session with no terminal, such as the desktop app, the VS Code extension or a cloud session, sends nothing.